**Design note: what the prompt carries when Claude returns JSON through a tool**

With tool use, Claude returns JSON as the arguments of a tool whose `input_schema` you define. The schema is one of several places to steer the result. The Python examples in the Claude Cookbook's JSON extraction recipe (April 3, 2024, model `claude-haiku-5-5`) also rely on the prompt and, in one case, on a request parameter.

Label sets can live in the prompt. The `print_classification` schema names no categories, and the user message supplies them: "Use the print_classification tool. The categories can be Politics, Sports, Technology, Entertainment, Business."

Usage rules can live there too. The `print_all_characteristics` tool has an open-ended schema, so its prompt explains that the tool takes an arbitrary number of inputs, with the characteristic name as key and the characteristic value as value, illustrated by `age: 28` and `eye_color: green`. That example also selects its tool in the call itself:

```python
response = client.messages.create(
    model=MODEL_NAME,
    max_tokens=4096,
    tools=tools,
    tool_choice={"type": "tool", "name": "print_all_characteristics"},
    messages=[{"role": "user", "content": query}],
)
```

Sets of scores need care on the reading side. For "The product was okay, but the customer service was terrible. I probably won't buy from them again.", the `print_sentiment_scores` call from `claude-haiku-5-5` gave `positive_score` 0.1, `negative_score` 0.7 and `neutral_score` 0.2, which total 1.0. The classification output was different. For a sentence about a quantum computing breakthrough, the same model rated all five listed categories: Technology 0.95, Business 0.3, Politics 0.02, Sports 0.01 and Entertainment 0.02. Those five numbers total 1.3, so an application should not depend on scores adding up to 1.0.